**Q: Drafting a content review Agent Skill for our help articles. Which checks go in the checklist, and what happens when one fails?**

A content review Skill can run in five steps, with three checks in the second step and a revise-and-recheck loop in the third:

```markdown
## Content review process

1. Draft your content following the guidelines in STYLE_GUIDE.md
2. Review against the checklist:
   - Check terminology consistency
   - Verify examples follow the standard format
   - Confirm all required sections are present
3. If issues found:
   - Note each issue with specific section reference
   - Revise the content
   - Review the checklist again
4. Only proceed when all requirements are met
5. Finalize and save the document
```

`STYLE_GUIDE.md` is the Skill's reference document holding your writing rules. On a failed check, Claude is told to record each problem with the specific section it concerns, revise, and go through the checklist again. Saving comes last, after every requirement is met.